**Encryption key configured.** is the message claude.ai shows when a customer-managed encryption key (CMEK) has been added on Claude Enterprise; click **Done** when it appears. The check behind it can take up to 30 seconds. A failure shows **The encryption key couldn't be added.** instead, which calls for finding the cause and retrying. From then on, the added key protects newly written data.